**Letting the office manager handle billing only**

Eleni owns her design firm's Claude Enterprise organization and wants the office manager, Paul, to handle billing without broader control. Paul is on the built-in User role. She added him to a group whose role carries billing permissions, and nothing changed.

Admin permissions in Claude Enterprise apply only to members in a custom role. Members on the built-in User, Admin, Owner or Primary Owner roles keep the access that their role grants, and admin permissions can't be added on top. Eleni needs to change Paul's role to "Custom" in Organization settings > Members and have him in a group assigned to a role with the permissions he needs. This removes his previous built-in role access, so his custom roles should also grant the everyday features he used as a User.